Sixteen tools let Claude operate on Railway, and most can be grouped by their names. Four begin with "list": list-deployments, list-feature-flags, list-projects, and list-services. Three begin with "get": get-feature-flag, get-logs, and get-status. Two begin with "create": create-deployment and create-project. The other seven are accept-deploy, delete-feature-flag, deploy-artifact, railway-agent, redeploy, set-feature-flag, and whoami. Together they make up the tool set of the Railway connector in the Claude marketplace.